**Who decides? Claude's role compared across three workflows**

Anthropic's guide "The AI investment firm" assigns Claude a different job in each compliance and legal workflow, and in several of them it names a person or system that decides or reviews.

| Workflow | What Claude does | Who decides or reviews |
|---|---|---|
| Surveillance alerts | Reads, rates, and drafts a recommendation | The compliance officer makes the call |
| Trade pre-clearance | Relays the outcome and logs the exchange | The firm's pre-clearance system decides |
| Questions about fund documents | Drafts answers for the business | Counsel review the drafts |

Surveillance alerts begin with systems that flag trades and messages that might break a rule; most of these flags, the guide observes, are false alarms. Claude rates each item's likelihood of being a real problem and drafts a reasoned recommendation to close or escalate it, and the officer decides from that write-up.

Pre-clearance differs because software makes the decision. An employee asks Claude, "Can I trade this?" The pre-clearance system checks the restricted list and holding-period rules and decides, while Claude passes the answer along and logs the exchange.

On the legal side, counsel also ask Claude to review side letters and trading and deal agreements. For the agreements, Claude checks the text against the firm's playbook, flags deviations, and drafts redlines, meaning marked-up proposed edits. A ready-made command for that review is included in Anthropic's open-source legal plugin for Claude and Claude Code.